In a lab's Slack channel, a research coordinator posts a question about a shipment schedule to her colleagues without tagging anyone. Claude, which was invited to the channel earlier, replies. She reports it to the Slack admin as a malfunction, believing the app speaks only when addressed by name.

The reply is expected behavior for the Claude app used with Claude Tag. Claude responds when it is @-mentioned, and it may also respond to other messages that it judges warrant a reply. An unprompted answer depends on that judgment, so when the coordinator wants Claude's response, she should write `@Claude` in her message. Claude reads and posts only in channels it has been added to and in direct messages.